An onboarding checklist tool at a newspaper stores role identifiers from the company's Claude Enterprise organization. To print one readable name, it downloads every role and loops until the identifier matches.

A direct lookup exists in the Admin API. `GET /v1/organizations/rbac_roles/{rbac_role_id}` returns a single custom role, meaning one of the organization's named permission sets, by its ID. The request requires the `read:members` scope and is available to Claude Enterprise organizations only. In the Python SDK the method is `retrieve`:

```python
client = anthropic.Anthropic()

role = client.beta.organization.rbac_roles.retrieve("rbac_role_01CdEfGhIjKlMnOpQrStUv")

print(f"id: {role.id}")
print(f"display_name: {role.display_name}")
```

The loop goes away, and the checklist reads the name from `display_name`. What the role grants comes from a separate endpoint, the same path followed by `/permissions`.